Any stable string is a valid value for `source` on a Claude API `search_result` block, the block that holds developer content for Claude to cite. A URL works, and so does an internal identifier like `kb://article-1234`, which lets a document with no public address be included. The companion field `title` should describe the result.

```json
{
  "type": "search_result",
  "source": "kb://article-1234",
  "title": "Resetting a Warehouse Scanner",
  "content": [{"type": "text", "text": "Hold the trigger for ten seconds."}],
  "citations": {"enabled": true}
}
```